`processed_at` and `id` are fields that persisted Claude Managed Agents (beta) events have and that the two preview events lack. Neither `event_start` nor `event_delta` has its own value for them. The single identifier found on a preview event is the `id` of the event being previewed, in `event.id` for a start and in `event_id` for a delta. The type strings stand apart too, since they do not follow the `{domain}.{action}` convention seen in persisted names such as `agent.message`.